**Exporting an empty host list, and what a mistyped SSH engine does**

To save and export an explicitly empty `coworkEgressAllowedHosts` or `sshHostAllowlist` (beta) list, an admin of a third-party (3P) Claude Desktop deployment picks "Allow none" in the Setup window; the other option for an empty list is "Not set". Separately, a typo or other unreadable value no longer fell back to the default engine but was treated as `builtin`, on all platforms, for the beta key `sshTransport`. Version 2.37337.1, released 2026-10-13, introduced both.